The top-level `system` prompt in a Claude API request should stay frozen for prompt caching. Interpolated values such as "current date: X", "mode: Y" or "user name: Z" land at the front of the prefix and invalidate everything downstream. Dynamic context goes later in `messages`, because a message at turn 5 invalidates nothing before turn 5. Use a `role: "system"` message where the model and platform support one (Claude Sonnet 5 does not), and text in a user message otherwise.

```json
{"role": "system", "content": "Terse mode enabled - keep responses under 40 words."}
```